A trade journalist is drafting a piece on software that carries out tasks on its own, and her editor wants to know where one set of statistics came from before it runs. The figures come from The 2026 State of AI Agents Report, so she can attribute them to a survey that Anthropic ran in partnership with the research firm Material. It reached over 500 technical leaders in the United States in late 2025, across company sizes and industries. Anthropic's stated purpose was to understand how organizations were adopting AI agents at the time and what they planned next, including where they saw opportunity in 2026. An accurate credit line therefore names both Anthropic and Material, gives the sample as over 500, and notes the US scope and the late-2025 timing.